The user profiles endpoint on `api.anthropic.com` doubles as a link check for Claude Platform OAuth apps (beta). Call it as `GET /v1/user_profiles/{id}?oauth_app_id=<client ID>`, where `{id}` is the customer's user profile ID (`uprof_…`) and the query value is your app's client ID. Include the header `anthropic-beta: user-profiles-search-2026-08-30` and authenticate as the app's operator service account. The answer is in `connection_status.type`, which describes that profile's connection to your app.